**Troubleshooting: An Older Claude Model Is No Longer Available**

**Symptom.** An application that names an older Claude model in its Claude API requests can no longer reach that model.

**Likely cause.** The model has been retired. A retired model is no longer available, while a deprecated model is one that will retire soon. Retirement statuses apply to the Claude API, Claude Platform on AWS, Claude Models on Google Cloud (Anthropic managed) and Microsoft Foundry. Amazon Bedrock and Claude Models on Google Cloud (Google managed) keep their own schedules.

**Fix for Opus.** Claude Opus 4.1 and Claude Opus 4 (Opus 4.0) have both been retired. Move either one to `claude-opus-5-6`. Avoid switching to `claude-opus-4-5` as a lasting fix: Claude Opus 4.5 is deprecated, its retirement date is 2027-01-22, and its own suggested replacement is also `claude-opus-5-6`.

**Fix for Sonnet.** Claude Sonnet 4 (4.0), Claude Sonnet 3.7 and Claude Sonnet 3.5 are retired. Claude Sonnet 4.5 is retired on Anthropic-operated platforms, although Amazon Bedrock's `bedrock-runtime` still serves it. In all four cases the suggested model is `claude-sonnet-5-6`.

**Fix for Haiku.** Claude Haiku 3.5 and Claude Haiku 3 are retired, and `claude-haiku-5-5` is what to adopt in their place. Claude Haiku 4.5 is a different case: it is still served under `claude-haiku-4-5`, so retirement does not explain a failure with that ID.